The CA fingerprint identifies the certificate authority (CA) that a Claude Enterprise MCP tunnel install uses, and it's the value to print when the proxy logs `tls handshake failed` on each request. Compare it with **Certificates** on the tunnel's page, which an Owner or Primary Owner opens from **Organization settings > Tunnels** in claude.ai. If you supply your own CA and it was never added, ask an Owner to add it to the tunnel. A revoked or expired CA calls for replacing the tunnel's CA.